**Q: Reviewing a teammate's LLM-as-judge setup for a Claude API eval tomorrow. Which biases should be on my list?**

Four of them:

- **Position bias** concerns the A/B order in a pairwise comparison. Look for order randomised per case, or both orders scored and averaged.
- **Verbosity bias** is a preference for longer answers. The judge prompt should say not to reward length for its own sake.
- **Self-preference** is the tendency to favour outputs resembling those of the judge's own model family. The exact model under test shouldn't be its own judge.
- **Label deference** comes from telling the judge which response is the "reference", "baseline" or "human" one. The prompt should reveal none of those labels.